**What happens to the data in a Claude message thread, and does it count as zero data retention?**

Message threads, a beta Messages API feature that briefly keeps a conversation on the server, are not eligible for zero data retention (ZDR). Using them has no effect on your use of other features that are ZDR eligible.

A thread's contents are the conversation, the system prompt and the tools. These are held in memory and encrypted under a server-managed key, and they are never written to durable storage. Deletion happens no more than 1 hour after the thread's last use, regardless of what expiry time the API set for it.